When a podcast network renamed its ad-sales vendor's account and dropped a transcription vendor in the same week, its developer had two chores: change one login that Claude uses and remove another. Out of habit he looked for a `PUT` or `PATCH` route.

In the Claude Tag API (beta, Claude Enterprise organizations only), updating uses `POST`. Both chores address one credential under the URL of its Bundle, `https://api.anthropic.com/v1/organizations/claude_tag/bundles/{bundle_id}`.

Sending `POST /credentials/{credential_id}` updates the credential, and the response is the updated credential. Sending `DELETE /credentials/{credential_id}` removes it, and the response reports the deleted credential's ID in `bundle_credential_id`. SDKs spell that field differently: `bundleCredentialId` in Java, `bundleCredentialID` in PHP, and `BundleCredentialID` in C# and Go. Both requests carry an Enterprise Admin API key and the Claude Tag API headers.